**How to check whether prompt length is slowing a Claude API voice agent**

A voice product is judged by the silence before it speaks. In the Claude Cookbook's latency example, the fictional insurer Acme holds its phone line to p90 time to first token (TTFT), while its chat agent, which can take longer on hard cases, is held to p50 time to last token (TTLT). Both must keep 95% of tasks correct. Since latency depends on how many tokens the model processes, measure what the prompt costs in seconds.

1. Make the system prompt unique and leave caching off.
2. Ask for one output token, so the time goes to reading the prompt plus a fixed overhead.

```python
def read_prompt(model, ledger_rows):
    paid = "\n".join((LEDGER_ROWS * 2)[:ledger_rows])
    system = f"(length {time.time_ns()})\n\n{MEMO_SYSTEM}\n\n=== PAID CLAIMS ===\n{paid}"
    request = single_request(QUESTION, Config(model, "low"), system=system, max_tokens=1)
    message, marks = timed_stream(**request)
    return message.usage.input_tokens, marks["done"]
```

In this Python function, `single_request` (builds a one-message request), `Config` and `timed_stream` (sends it and times it) are the notebook's helpers. `MEMO_SYSTEM` is the adjuster prompt, `QUESTION` is the user message, and `LEDGER_ROWS` supplies lines that set the length.

3. Run each length three times and keep the fastest, which drops busy moments on the service.
4. Compare the result with your target. In the November 2, 2026 run, growing from about 17,000 to 200,000 tokens added roughly half a second on Claude Opus 5.5, Claude Sonnet 5.5 and Claude Haiku 5.5.
5. Act on it. Send fewer input tokens where you can. If every token is needed, keep them server-side with prompt caching or message threads so each call doesn't reprocess or resend them.